**The context schema**

The context schema is a second, smaller schema in the Claude Cookbook guide "Content policy enforcement with Claude". It holds placement facts that the platform knows before review starts: where an ad will run, its channel, and whether the advertiser is managed or self-serve. Application code passes these values in when requesting a verdict, and nothing is ever extracted for them. They allow a rule to be limited to one context, such as "only in New Jersey". The Python notebook loads it this way:

```python
import json
import pathlib

DATA = pathlib.Path("data")
context_schema = json.loads((DATA / "ad_creatives" / "context.json").read_text())
```